Kenji, a cloud engineer at a games publisher, was asked to point the company's Claude Desktop installs at a different Bedrock option. He already had a region and a base URL in the managed configuration (the settings that administrators provision for the app) and expected to learn a new set of keys.

Claude Desktop v1.13576.0, released on 2026-06-16, added Bedrock Mantle as an inference provider option for third-party (3P) deployments. An inference provider is the service that runs the model for the app. Bedrock Mantle reuses two existing managed configuration keys: `inferenceBedrockRegion` for the region and `inferenceBedrockBaseUrl` for the base URL. Kenji puts his Bedrock Mantle values in those same keys. For authentication he has two choices: a bearer token or a credential helper.